**Q: When will the claude-for-legal privilege log skill actually say something isn't privileged?**

Only in unambiguous cases. The privilege-log-review skill in Anthropic's litigation-legal plugin reserves its ❌ mark (confidently not privileged) for five situations: no attorney is involved anywhere; business advice merely has a lawyer CC'd, since copying legal doesn't make it privileged; the item is underlying facts, which aren't privileged, though communications about facts can be; a copied third party is clearly outside privilege, which breaks confidentiality; or an attachment is independently non-privileged. If any of these is close, the entry goes to the uncertain bucket and is flagged instead. Examples are a third party who might be an agent, or a lawyer's CC that might actually be on a legal request.